Restricting what a Model Context Protocol (MCP) server can do takes a small edit to `.mcp.json`. Without sandboxing, the filesystem MCP server is launched like this:

```json
"command": "npx",
"args": ["-y", "@modelcontextprotocol/server-filesystem"]
```

With sandboxing, `npx` shifts into the argument list and a wrapper takes its place:

```json
"command": "srt",
"args": ["npx", "-y", "@modelcontextprotocol/server-filesystem"]
```

The wrapper `srt` is the command of Anthropic Sandbox Runtime, for which confining MCP servers is a key use case.